A frontend developer on a container-security tool has sketched a success page and is hunting for where to register its URL. The idea is that a customer follows an enrollment link to Anthropic's Verification Portal, links their user profile (the record Anthropic uses to identify that end customer's traffic) to their organization, and lands back in the tool.

That return trip doesn't happen. The portal doesn't send the end customer back to the product, Anthropic doesn't notify the platform that linking took place, and the user profile has no field saying it is linked.

The workable design puts the instruction in the tool's own interface, beside the button that creates the link: "When you've finished in the portal, come back to this page." To show which Anthropic programs apply to the customer, the tool can retrieve the user profile and read its `programs` field.